**FAQ: telemetry destinations for Claude API traces**

A telemetry destination is the OpenTelemetry endpoint to which the Claude API exports spans.

*My script sends `telemetry-destinations-2026-08-11`. Is that still required?*

No. OpenTelemetry export came out of beta on December 16, 2026, and the telemetry destinations API stopped requiring that beta header on the same date.

*Where do created and updated destinations show up?*

In the Compliance API Activity Feed, as `platform_telemetry_destination_created` and `platform_telemetry_destination_updated` activities.

*A recent activity shows `https://collector.example.com`, but the URL I configured was longer. Is something wrong?*

That is the expected record. From December 16, 2026, these two activity types held only the scheme, the host, and any port of each destination URL. Two destinations that differ only in their path therefore look the same in this field.

*Were older activities shortened to match?*

They were not. Activities recorded before the change keep the whole URL.

*Part of my application uses the OpenAI-compatible endpoint. Does my destination see that traffic?*

API tracing began to cover `POST /v1/chat/completions` on December 15, 2026. Look for spans named `anthropic.chat.completions.create`.

*Do those requests send more than spans?*

That depends on the destination's setting. A destination set to Full content also receives the prompts and responses of requests to the OpenAI-compatible endpoint.